If you find that your personal Claude data can't be brought into your employer's Enterprise workspace, even when an admin initiates the move, the cause may be one of two organization settings. You can still keep a record by exporting your data beforehand, although the files you originally uploaded won't be part of that export. The settings responsible are HIPAA readiness and customer-managed encryption keys, known as CMEK; an Enterprise organization using either one accepts no data from personal accounts.